Colleagues keep messaging Tomasz, a platform engineer, to ask what the prompts in his Claude Code setup command mean. He needs a checklist for rewriting them. His command asks its questions through AskUserQuestion, the tool a slash command uses to collect choices from the user during execution. The interactive-commands reference in the plugin-dev command-development skill (anthropics/claude-plugins-official) lists five question-design best practices:

1. **Clear and specific**: the question should be unambiguous.
2. **Concise header**: the short label stays at 12 characters or fewer for clean display.
3. **Helpful options**: labels are clear, and descriptions explain the trade-offs.
4. **Appropriate count**: 2-4 options per question and 1-4 questions per call.
5. **Logical order**: questions flow naturally from one to the next.

Working through the list, Tomasz replaces a vague prompt such as "Database?" with "Which database should we use for this project?" and gives every option a description.